A developer on a coding-assistant platform defined one enum, with values on and off, for everything to do with a customer's enterprise safeguards. Parsing failed the first time the API returned `pending`.

Enterprise Frontier Safeguards (EFS) on Claude Platform uses two separate sets of values in the `programs.efs` object, which comes back when a user profile is retrieved with `GET /v1/user_profiles/{id}`. The overall `programs.efs.status` is `pending`, `active`, or `rejected`. The `programs.efs.features` object says what the approval covers, and each feature in it has its own `status`, either `active` or `inactive`.

He needs two enums: a three-value one for the overall status and a two-value one for each of `data_retention_exemption`, `cmek`, `storage`, and `human_review_exemption`. The first drives the approval label in his console, and the second shows whether each feature is covered.